A municipal-events chatbot used to answer short questions about parking and opening hours. Since spring it also plans multi-stop festival days, and its system prompt has been rewritten to match. The developer still relies on a reasoning-depth setting chosen from a test whose files she nearly deleted.

On the Claude API, the effort curve, meaning how cost and quality move across values of `output_config.effort`, belongs to one workload and one model. Her earlier result described the old traffic and the old prompt. Three events call for a re-sweep: a model migration, a major prompt change, and a workload shift. She has had two of them. The sample requests and the outcome check should be kept where the sweep report says they live, so that the comparison can be run again whenever one of these changes arrives.